The `path_prefix` argument of `anthropic_beta_memories`, the Anthropic Terraform provider's data source for listing the memories in a memory store, carries a warning. The value set there appears in request URLs. For that reason it should not include secrets or personally identifiable information. A prefix such as `/notes/` filters the listing without containing either.

```hcl
data "anthropic_beta_memories" "example" {
  memory_store_id = "memstore_..."
  path_prefix     = "/notes/"
}
```